**CloudTrail captures API calls automatically, so my Claude Platform on AWS model requests and batch jobs are already being logged, right?**

Not unless you've configured it. AWS CloudTrail sorts Claude Platform on AWS operations into Management events, which are logged by default, and Data events, which are not. Inference is a Data event, and so are batch operations. To record them you need an explicit data event logging configuration in your AWS account, and that configuration brings additional CloudTrail charges.

The same opt-in rule covers file, skill, model, user profile, and usage and cost report operations. If you expect to look up any of these calls in CloudTrail later, set up data event logging first and budget for the extra cost.